Kwame, a junior analyst at a chain of gyms, asked AI for a database query, pasted it straight into the monthly membership report, and learned afterward that it counted cancelled members.

What he skipped is called Discernment in the 4D Framework for AI Fluency, the four-competency model in Claude Academy's AI Fluency for Builders course. Discernment means evaluating what AI gives back before acting on it. For builders, any concern about evaluating or trusting what AI produces falls under this competency.

The timing is the important part: the evaluation comes before the action. Next month Kwame reads the query, compares what it selects with what he asked for, and only then uses it in the report. Discernment and Description together make up the framework's inner loop, which guides everyday interactions with AI.